**I assumed the pptx skill in anthropics/skills had a single script that renders a .pptx straight to JPEGs at 150 resolution. Is that how its slide-to-image step works?**

No, the slide-to-image workflow in the pptx skill has two stages, with a PDF in the middle. In the first stage, the skill's wrapper script uses LibreOffice to convert the `.pptx` into a PDF:

```bash
python scripts/office/soffice.py --headless --convert-to pdf output.pptx
```

In the second stage, `pdftoppm`, a tool from Poppler, turns that PDF into JPEG files:

```bash
pdftoppm -jpeg -r 150 output.pdf slide
```

The final argument, `slide`, is the start of each output filename, so the images come out with names such as `slide-1.jpg`. The `-r 150` option belongs to the `pdftoppm` stage, which reads `output.pdf` and not the `.pptx`.